**Two engineers talk about error signals in Claude Managed Agents workflow runs**

Priya maintains a client for Managed Agents (beta) whose agent starts dynamic workflow runs, which are jobs that spread many pieces of work over threads in the session. Tom has just joined her team.

**Tom:** The log shows `workflow_run.error`. Can I drop that run from our list of open runs?

**Priya:** Leave it in. A run enters the list at `workflow_run.created` and leaves only at `workflow_run.status_ended`. The error event doesn't close it.

**Tom:** Later there's a `session.status_idle` with `retries_exhausted`. Is that the finish?

**Priya:** It means the agent gave up on an error, and we never count it as done. When a run ends, the server sends the agent an ending notice. That idle can land before the agent read the notice or after, and nothing in it tells us which.

**Tom:** So how do we proceed?

**Priya:** Watch the session's status. If it goes back to `running` without us doing anything, the agent is taking its turn on a notice, and we wait for the next idle. If it stays idle, we call it a failed agent turn. Then we either send a `user.message` so the agent can continue, or we read each run's result from its `workflow_run.status_ended` event.

**Tom:** Are other idles ambiguous in the same way?

**Priya:** `requires_action` and `budget_reached` are also silent about the notice. The basic loop exits on an `end_turn` idle with no run open, or on termination, and keeps waiting at every other idle. Handling `budget_reached` and `retries_exhausted` is our code's job.